Marek's team keeps shared schema pieces, such as a postal address definition, on an internal web host, and several MCP servers refer to them. He writes the company's MCP client library and wants administrators to be able to let it download those pieces.

Under the Model Context Protocol (MCP) specification 2026-07-28, an implementation must not automatically follow a JSON Schema `$ref` (a pointer to another schema) to a network URI, but it may offer an opt-in mode that fetches non-local `$ref`s. That mode must be disabled by default, so Marek ships it switched off.

When an administrator enables it, the mode should enforce an allowlist of hosts, or at minimum reject loopback, link-local and private network addresses. It should also apply timeouts and size limits and log the URIs it dereferences. Marek chooses an allowlist containing his schema host and adds the timeouts, size limits and logging.